Five plans include computer use in the Claude Code CLI: Pro, Max and Ultra, plus Team and Enterprise, where it's a public beta. Computer use means that Claude can open apps, click, type and see the screen on macOS. Without one of these plans, `/mcp` doesn't list the `computer-use` server. To find out which subscription a session is running under, enter the `/status` command.